**To save as much context as possible, can I defer 100% of my tools, search tool included?**

The Claude API doesn't allow it. Setting `defer_loading: true` keeps a tool's definition out of the context window until Claude finds it through the tool search tool, and a request must leave at least one tool non-deferred. If the flag is on every entry, including the search tool, you get an HTTP 400 `invalid_request_error` with this message: "At least one tool must have defer_loading=false. All tools cannot be deferred."

The fix is to declare the tool search tool with no `defer_loading` field, which it should never carry:

```json
{
  "type": "tool_search_tool_regex_20251119",
  "name": "tool_search_tool_regex"
}
```

Your other tools can then stay deferred.